A business adopting Claude through a partner may need someone to buy it from and someone to help deploy it and build with it. Anthropic assigns the first job, selling Claude and holding the commercial relationship, to resellers, and the second to services partners. One company can fill both roles, and Anthropic says many do. Both roles belong to the Claude Partner Network.